Finding out which versions of an eligibility list exist through the Claude API means naming the list with the `policy` parameter and reading back results that run from the newest version to older ones. Only platforms with Anthropic's approval for this can make the request. The beta User Profiles operation that serves it is called List Eligibility Lists, a GET request to the following path:

```
GET /v1/user_profiles/eligibility_lists
```